**Design note: one Claude Enterprise organization with a regulated function inside it**

*Context.* Four settings in a Claude Enterprise rollout are hard to undo: domain claiming, how many organizations to run, the group mapping, and retention. Before the stakeholder kickoff, each must be decided or sitting with an owner and a decide-by date. This note records how Pluto, the example company in Claude Academy's deployment course, answered three of them given its regulated function, Payments & Trust.

*Number of organizations.* Pluto chose one, which keeps all five business units in a single rollout and a single usage pool.

*Group mapping.* Groups follow the org chart, with a cross-unit Engineering group and a dedicated payments-eng group added. The dedicated group isolates the regulated function's settings without a second organization.

*Retention.* Pluto's retention setting is organization-wide, and it is set to the shorter window that Payments & Trust requires. The Compliance API is on, and the security review has a named reader.

*Resulting posture.* The regulated function runs through the ordinary system as one posture, with no special machinery and no set of five separate exceptions. Besides its own group and the shorter retention window, it has:

- the same surfaces as neighboring groups, with Claude Code held until visibility reporting is in place
- read-only connectors
- approve-first governance
- a group cap sized like any other, with each increase request reviewed before approval

An organization that is regulated as a whole takes this same set as its baseline.